Devin, Cognition's autonomous AI software engineer, can act without being asked. As of a July 10, 2026 claude.com article, it can watch a Slack channel and jump into an issue without being tagged, or monitor production and triage a spike on its own. Silas Alberti, Cognition's SVP of Research, said that when Devin gets one of these right, it feels "like a real engineer on the team."